`results.jsonl` and `traces/` are the outputs that the eval report in `/claude-api build-eval` reads, and their shape is the only contract the report needs. For a Claude application that already has a harness (a script that runs the app over inputs), the workflow adds a thin adapter that emits `results.jsonl` and `traces/` in that shape. The harness is not swapped out for the workflow's own scaffold. An existing grader, the function that scores each output, is treated similarly: it gets wrapped rather than rewritten.